Claude for Education is a version of Claude that Anthropic tailored for higher education institutions. It was announced in a post titled "Introducing Claude for Education." At launch it came with Learning mode and new programs for students, and three institutions received campus-wide access. It appears among Anthropic's education resources on how schools, teachers, and students work with Claude.